Marisol runs observability for a logistics company whose teams work in several Anthropic workspaces. She wants their trace data to arrive in the collector her team already watches, and she wants that setup kept in Terraform.

The Anthropic Terraform provider, which is in public beta, handles this with the `anthropic_telemetry_destination` resource. It represents an OpenTelemetry destination and bundles four things: an OTLP/HTTP endpoint, the request headers sent with every delivery to that endpoint, what the exported spans contain, and which workspaces the destination covers.

A destination belongs to an organization rather than to a single workspace. A workspace's spans go to every enabled destination that covers it. If Marisol defines one destination for her central collector and a second for another team's collector, a workspace covered by both sends spans to both, as long as both are enabled.